Lucas started a long test migration before leaving the office, and it hit his usage cap. He set a phone alarm for the reset time so that he could log in and type "continue."

The alarm is unnecessary in Claude Desktop on 3P, version 20.10192.0 or later. A local Code session, or one on an SSH host, that was stopped by the `inferenceMaxTokensPerWindow` token budget can continue by itself when the next window starts. Claude Desktop sends the session a message that asks Claude to continue, even while nobody is at the device, and the session keeps its permission mode. The new tokens count toward the new window.

Claude Desktop doesn't continue the session if the next window starts more than 24 hours later. Lucas should also leave **Auto-continue when limits reset** selected on the card that reports the limit.